People who keep their meetings, notes and tasks in Wispr Flow and want Claude to treat that material as native context can find an integration for it in the Claude marketplace. The listing sums up its purpose as bringing a user's meetings into Claude. It goes by the name Wispr Flow, and its address is claude.com/marketplace/plugins/wispr-flow.